Supplying the API key from the program itself means building the Claude API client step by step. In Rust, a single expression covers it:

```rust
let client = ClientBuilder::from_env().api_key("my-anthropic-api-key").build()?;
```

The string is a placeholder for a real key, and the chain finishes with `build()?`. A different server address or a function that fetches access tokens is configured the same way, through `.base_url(...)` and `.credentials(...)`. The type that holds all three methods is `ClientBuilder`, part of the Anthropic Rust SDK, which is in beta.